A contract-comparison tool keeps appending lengthy agreements to one conversation. On the latest question, the response holds a fragment of reasoning and no answer, and the developer's parser crashes because it expects text.

This happens when the context window, 1M or 200k tokens depending on the Claude model, fills up while Claude is still thinking. Thinking tokens count toward the window like all other output, and thinking comes before the text response. If the limit cuts off the output during the thinking block, the turn is truncated and contains no text response at all.

The parser should tolerate a turn without text. To see the limit coming, the tool can read the `usage` field on each Claude API response or estimate requests with the token counting API. Server-side compaction is the primary strategy for managing context in long-running conversations.